`BetaToolResultBlockParam.Content` is the return type of every function given to a `BetaRunnableTool` in the Claude API's Java SDK. The SDK's tool runner, currently in beta, sends this value back to Claude as the tool result. For text, the static method `ofString(...)` builds the `Content`. A numeric result has to become a `String` before it is wrapped, which `String.valueOf` handles in the addition tool below, where `CalculateSum` holds the fields `a` and `b`.

```java
BetaRunnableTool calculateSum = BetaRunnableTool.of(
    CalculateSum.class,
    input -> BetaToolResultBlockParam.Content.ofString(
        String.valueOf(input.a + input.b)));
```